**I expected my approval hook to get `(name, args)`. It gets one object. What is it?**

It's a `BetaConfirmContext`, the single argument to `confirm` in Claude's beta browser toolset. Python imports it from `anthropic.tools.browser`, and TypeScript from `@anthropic-ai/sdk/helpers/beta/toolsets`.

The action's name is in `member`, its arguments are in `input`, and the page address is in `tab_url` (`tabURL` in TypeScript). In Python, convert the input with `context.input.to_dict()` before serializing it. TypeScript code can serialize `ctx.input` as it is.

```python
from anthropic.tools.browser import BetaConfirmContext

def confirm(context: BetaConfirmContext) -> bool:
    name = context.member
    args = context.input.to_dict()
    page = context.tab_url  # can be None
    ...
```

Plan for a tab without a URL, where Python gives `None` and TypeScript gives `undefined`. Escape the URL and input before showing them to anyone.